With a short gap before her next meeting, Elena, a freelance developer, wants to keep studying. Yesterday she finished a lesson about log and progress messages in the Model Context Protocol (MCP), and she is unsure what comes next or whether it fits into twenty spare minutes.

The next step in the Claude Academy course "Model Context Protocol: Advanced Topics" is "Notifications walkthrough". It is lesson 4 of 11, and its listed length is 15 minutes, so it fits her gap. The lesson sits in the "Core MCP features" part of the course, directly after "Log and progress notifications", the one she just completed.

Elena opens the course in Claude Academy and selects "Notifications walkthrough" from the lesson list. When she has more time later, the lesson after it is "Roots".